**If I add `headers` to one plugin in `marketplace.json`, won't Claude Code send that token with the other plugins' downloads too? They're all on the same host.**

It won't. Headers set on a plugin's entry travel only with that entry's download, so other plugins on the same host don't get them. Same-origin sharing is how headers on the marketplace's `url` source behave.

The same narrow scope applies to a `headersHelper` on the entry, a command whose printed JSON object Claude Code sends as headers. Claude Code runs it only when a user installs or updates that one plugin by itself. Entry-level `headers` and `headersHelper` both need Claude Code v2.1.238 or later, and a `marketplace.json` entry with `headersHelper` must also set `"strict": false`.